**Design note: reusing a live workspace for Enterprise Frontier Safeguards**

*Context.* Our company is approved to offer Enterprise Frontier Safeguards (EFS) to customers on Claude Platform. EFS can be turned on for a new workspace or for an existing one. This note records what we weighed before deciding whether to convert a workspace that already serves traffic.

*Access Transparency coverage.* This feature logs the occasions when Anthropic personnel access covered data. Enabling EFS switches it on for good in that workspace, with a possible gap of up to 2 hours in which nothing is recorded. A workspace that already carries traffic has an extra limitation: some of its requests can remain outside Access Transparency for the whole time they are kept.

*Effects that a new workspace does not avoid.* In both cases, EFS turns off Anthropic Human Review, in which an Anthropic team looks at safety monitoring findings. Turning it off ends our Claude Code data sharing in the Development Partner Program, and that applies to the whole organization rather than one workspace.

*Storage commitments.* After we attach our bucket, it becomes unavailable to every other Anthropic organization for customer-owned storage. If we attach a customer-managed key, we cannot undo that attachment.

*Decision.* We will create a new workspace for EFS traffic, because the uncovered-requests limitation is tied to an existing workspace that carries traffic. The cloud team confirms the bucket and key choices before anything is attached.